End-to-end automation of any process, scaled with full control, is a promise made in one Claude Marketplace listing. The method it describes has two parts: writing a simple description from which an AI workflow is built, and choosing where people step into that workflow. The listing belongs to monday, which offers this as one of the capabilities of its AI workspace.